**Keeping `/ship` and `/steward` off behind a custom launcher**

Claude Code 2.1.331 brought two new commands, `/ship` and `/steward`, and third-party (3P) deployments of Claude Desktop kept them off through an environment variable that the app sets. A custom launcher that starts Claude Code and wipes or filters the environment has to set the variable again itself, and order matters: the export goes after the clearing or filtering step. The variable, introduced on 2026-11-24 in v7.37095.0, is `CLAUDE_CODE_DISABLE_SHIP`.

```sh
# after clearing or filtering the environment
export CLAUDE_CODE_DISABLE_SHIP=1
```